A museum audio-guide backend sends certain Claude API calls through a gateway that adds its own credential, so those calls strip `X-Api-Key`. After an SDK upgrade, gateway logs show the app's key arriving anyway.

In the SDK versions for API version `2026-10-21`, the key travels as `Authorization: Bearer <key>`. Removing `X-Api-Key` therefore no longer keeps it off a request, and `Authorization` is the header to remove. The Go backend changes one option:

```go
// Before
client.Messages.New(ctx, params, option.WithHeaderDel("X-Api-Key"))

// After
client.Messages.New(ctx, params, option.WithHeaderDel("Authorization"))
```

Other languages have equivalents:

- Python: `extra_headers={"Authorization": omit}`
- PHP: `'extraHeaders' => ['Authorization' => null]`, or remove the header in a middleware if the removal applied to the whole client
- Ruby: `extra_headers: {"authorization" => nil}`

This suits requests meant to carry no credential from the client, since an authentication token uses `Authorization` too.